Protecting patient data that AI touches during clinical research starts at the design stage, where data minimization and purpose limitation belong as principles instead of being added later. An organization should also encrypt data in transit and at rest, grant access by role, keep breach-notification procedures, and hold appropriate agreements with any vendor that accesses protected data. These recommendations come from the Enterprise AI Transformation Guide for Life Sciences by Anthropic.